**Never detached, still `404`: a Claude Tag Bundle target**

Detachment is just one of three reasons the beta Claude Tag API (Claude Enterprise only) reports `404` for a valid Bundle target ID. When nobody detached the target, look at the Slack channel or workspace it names, which may no longer be set up in Claude Tag. Then confirm the pairing, since a target that belongs to another Bundle produces the same status. The ID under inspection sits in the `{target_id}` part of the path and begins with `btgt_`.